**Why an installed plugin can stop updating or disappear**

A plugin that someone installed from Anthropic's directory can stop receiving updates, and the installed copy may be removed. Both can follow when the plugin's developer asks the directory to stop listing it. An end to updates is the stated result for existing installs, while removal of the copy is possible but not certain. The developer triggers this by selecting **Delist plugin** on the plugin's page in the developer portal at claude.ai/directory/manage.